Nobody at a ferry timetable company remembers whether the connection between claude.ai and their sailing-lookup tools dates from the early trial period. The developer assigned to deploy the current software has asked around in chat and received conflicting guesses.

The answer is on the MCP tunnel's own page in claude.ai. Any one of these signs marks it as a research preview tunnel:

1. The page carries a **Beta** badge.
2. The page shows **Beta token**.
3. The page has no **Connect tokens** section.

The third sign is an absence, so a missing badge alone does not settle the matter, and the developer should also look for that section. If any sign applies, the first step is to read the "Upgrading from research preview" guidance for MCP tunnels in Claude Enterprise, ahead of the deployment work.